**The `Sentry-Bearer` scheme**

`Sentry-Bearer` is the authorization scheme through which a Sentry org auth token or internal integration token reaches `mcp.sentry.dev`, and it is the only way such tokens get there:

```
Authorization: Sentry-Bearer <token>
```

The scheme is fixed by the server, no org can change it, and the Claude Managed Agents vault cannot send it. SSO-restricted orgs consequently have no in-vault workaround. The README of Anthropic's Sentry triage quickstart covers a `sentry-cli` alternative under "Known limitations".